**Exercise: which Claude API `messages` arrays may contain a `system` entry?**

On models that support it, the Claude API accepts a `{ role: "system", content: ... }` entry inside `messages`. Such a mid-conversation system message delivers an operator instruction, such as a mode switch or injected state, after the conversation has begun. It is used instead of rewriting the top-level `system` parameter, which means the cached prefix survives and the instruction still has operator authority.

Decide whether each role sequence is allowed.

1. `system`, `user`
2. `user`, `system`
3. `user`, `system`, `assistant`, `user`
4. `user`, `system`, `user`
5. `user`, `assistant` (plain text), `system`
6. `user`, `assistant` (ending in server-tool use), `system`

**Answers**

1. Not allowed, because the entry cannot be `messages[0]`.
2. Allowed. It follows a user message and is the final entry.
3. Allowed, since an `assistant` turn comes after it.
4. Not allowed. When anything follows the entry, it must be an `assistant` turn.
5. Not allowed. An `assistant` message may precede it only when that message ends in server-tool use.
6. Allowed under that exception, and it is last.

A correct sequence still fails on an unsupported model, which returns a 400 with `role 'system' is not supported on this model`.

**Follow-up (TypeScript SDK):** after sending sequence 2, why does `console.log(response.content[0].text)` not compile? The array is `ContentBlock[]`, a discriminated union whose members are distinguished by `.type`. Check that field first:

```typescript
for (const block of response.content) {
  if (block.type === "text") console.log(block.text);
}
```